Leave the iteration limit unset on a rubric-graded job in Claude Managed Agents (beta), and the agent gets 3 iterations of graded work. A developer who wants more room for revision can ask for a higher number, such as 5, but nothing beyond 20. The number is set in `max_iterations`, an optional field on the `user.define_outcome` event, which is the event that starts a session's grade-and-revise loop for one checkable deliverable.